A feature name found in a native platform reference for the Zoom Video SDK may not match the name used on the Unity side, and some of the docs may differ as well. The partner-built Zoom plugin in the anthropics/knowledge-work-plugins repository raises this as a possibility to watch for, in the Unity versioning and compatibility reference of its video-sdk skill. The component that the warning covers is the Zoom Video SDK Unity wrapper, distributed as `unity-zoom-video-sdk-0.0.2-beta.zip`.